**Q: Ran `/ship` in Claude Code on our GitLab repo and got "rejected your token". What now?**

That message means Claude can't see a check or a comment on your merge request, either when `/ship` starts or during the watch (Claude's ongoing work on the merge request). On GitLab, Bitbucket, and Azure DevOps, the same problem can also show up as `rejected your sign-in`, `refused access to this repository`, `refused git's saved`, or `refused your saved sign-in`.

Replace your saved token. Follow the steps printed under the message, or type `/steward` to get them, including any arguments you used before. Once the new token is saved, retype the `/ship` or `/steward` command that first printed the message.